**Q: I'm new to this. Before the Claude Cookbook fraud agent looks at behavior patterns, how does it know the user even authorized the payment?**

It calls a custom tool named `verify_mandates`. The fraud review agent, built on Claude Managed Agents and MongoDB Atlas, reviews agent-initiated payments that carry AP2 (Agent Payments Protocol) mandates, which are signed credentials proving a user authorized the payment. The tool takes one required input, `transaction_id`, and validates the Checkout Mandate and Payment Mandate JWTs for signature, constraints and double-spend.

Its tool description tells the agent to run it first. The description also says to reject immediately if any one of three results comes back: `valid=false`, `constraints_satisfied=false` or `double_spend_detected=true`.